Budget planning for a game-modding toolkit starts from a pilot. In it, modders handed Claude Opus 4.8 one written brief and collected finished scripts later. The launch version adds a live chat panel where modders reply after each change, and the developer is about to reuse the pilot's token figures for it.

Those figures may run low. Token usage and behavior of Claude Opus 4.8 can differ between two styles of coding agent. An autonomous, asynchronous agent, like the pilot, has a single user turn. An interactive, synchronous agent, like the chat panel, has multiple user turns. The model tends to spend more tokens in the interactive style, chiefly because it does more reasoning after user turns.

The chat panel needs its own measured estimate. To keep usage efficient there, the developer can reduce how many interactions modders are required to make.